The effort level in Claude Enterprise is displayed next to the model name in the interface. It involves a trade-off: higher effort produces more thorough responses, and it also consumes more tokens, the unit in which usage is measured. Users should therefore match the effort level to the task at hand. Admins can include this point in what they tell users during onboarding.